The Design plugin for Claude Cowork is built to accelerate design workflows, from exploration through pixel-perfect specs. It covers six kinds of work: critique, design system management, UX writing, accessibility audits, research synthesis and dev handoff. Two of its commands are `/design-system`, for auditing, documenting or extending a design system, and `/ux-copy`, for writing or reviewing interface text. Where an admin manages plugins, the Design plugin may not be available yet.